**FAQ: the reach of your key on Claude Enterprise, and what happens when it can't be used**

These answers apply to Claude Enterprise organizations with a customer-managed encryption key (CMEK).

*What do Compliance API callers see when our key can't be used?*
Local session transcripts, which come from sessions on users' machines, are encrypted with your key. Without a usable key, the messages endpoint answers with 503 Service Unavailable in place of transcript content. Session metadata continues to be listed.

*Does revoking the key lock everything in search?*
No. Content that was indexed before your key took effect remains under Anthropic's key until someone updates or deletes it, and revocation doesn't lock it. Other data written before the key took effect is also under Anthropic's key.

*Are backups encrypted separately?*
Backups and snapshots inherit the key. The key also covers chat content, including skills and plugins, along with chat attachments and project attachments. For skills that your connectors provide, cached skill lists and saved skill approvals are the two exceptions, and both sit under Anthropic's key.

*Is a Security posture attestation under our key?*
Only its comments are. The rest of each attestation is not.

*What about releases in the Plugins API?*
Your key encrypts each plugin version's files, version number, display name, description, release notes, and list of components, such as skills and commands.

*Can anything else end up outside our key?*
Yes. Anthropic can preserve specific records under its own key in three narrow cases. Some searches also place the typed terms in the request URL, so those terms might be recorded in logs that your key doesn't cover.